**Looking up details of a file the assistant created with a tool**

When the assistant produces a file through tool use and you want information about that file, the Claude Compliance API has a dedicated lookup. Put the file's id in the path and send a GET request to `/v1/compliance/apps/chats/generated-files/{claude_gen_file_id}`. What comes back is the metadata for that one file. In the Claude API reference, this operation goes by the name "Get Claude-generated file metadata".